**Q: Smallest example of `computer_toolset_20260801`? Which VNC library does it pull in?**

The Computer Toolset Quickstart, and it uses no VNC library. This project in Claude Quickstarts (GitHub repository anthropics/claude-quickstarts) is the minimal VNC example of Claude's computer toolset, `computer_toolset_20260801`, written in Python and TypeScript. Its small driver handles one desktop over VNC using the RFB protocol, without a VNC library. Alongside the driver are two scripts: one runs the driver with the tool runner, and the other exercises it without a model. The quickstart shows the interface and is not production code.